A telecom's sync service for Claude Enterprise cloud sessions saves the newest timestamp it has seen and resumes from there. Messages from long-running turns occasionally never reach its archive.

That bookmark is unsafe when polling the Compliance API's remote session list, `GET /v1/compliance/apps/sessions/remote`, with `order_by=updated_at`. The `updated_at` field, a session's latest transcript activity time, can trail the activity, in a long turn by 1 hour or more. One session's time can also be stored after another session's later time.

Record when each run starts, and set the next `updated_at.gte` to about 2 hours before the last completed run's start. If that run began at 10:00 UTC on December 3, 2026, pass `updated_at.gte=2026-12-03T08:00:00Z`.

A run is complete when it reaches a `null` `next_page` and its transcripts have been fetched, so a crashed run doesn't move the bookmark. The first listing in the default order counts as a run.